**Keeping re-opened sessions on a self-hosted runner**

*Q: On our Claude Code self-hosted runner, someone re-opens a session, has nothing to run yet, and the runner releases it at the startup timeout. Is raising `--startup-timeout-min` my only option?*

A: No, there's a flag for this case. Claude Code 2.1.359 (January 5, 2027) added this option to the self-hosted runner:

```text
--ready-idle-counts-as-idle
```

With it, a session that was re-opened with nothing to run is kept until `--release-idle-session-min` instead of being released at `--startup-timeout-min`. In other words, the flag changes which of the two limits applies to such a session: the idle-release limit takes over from the startup timeout. It addresses re-opened sessions that have nothing to run, which is the situation you describe.